**`advisor_tool_result` leftovers: harmless, with two exceptions nearby**

`advisor_tool_result` blocks hold the results of the Claude API advisor tool, which lets one model consult another. If a later request omits the tool but still sends the `advisor-tool-2026-03-01` beta header, these blocks raise no error, and the model has no advisor to call on that turn. A 400 remains possible for two other reasons. One is an advisor call that is still pending. The other is that removing the tool invalidates earlier thinking blocks, which fails where the history-editing check is enforced unless `thinking.block_binding.prefix_mismatch_behavior` is `"drop_block"` (beta `thinking-binding-controls-2026-08-01`) from that request onward.